A memory tool and a web search tool differ in reach: the world of the memory tool is not open, and the world of the web search tool is. The Model Context Protocol (MCP) specification of 2026-07-28 uses this pair as its example for one of the hints in `ToolAnnotations`, the object that describes a tool to clients. That hint is `openWorldHint`, where `true` suits the search tool and `false` suits the memory tool, with no guarantee of accuracy.